A 70% reduction in over-inferencing rates is the first result listed in one of Anthropic's Claude Platform customer stories. The company credited with that reduction builds AI customer service agents on Claude and connects them to enterprise ticketing systems and customer databases. It is Decagon, and the figure comes from Anthropic's case study titled "Decagon delivers white-glove customer service at scale with Claude."